**Doesn't write access imply read access?**

*In most systems I've used, write includes read. I gave my Enterprise Admin API key `write:plugins` so a script can upload plugin versions. It should also be able to list plugins first, shouldn't it?*

Not here. For Enterprise Admin API keys in Claude Enterprise, a write or delete scope leaves the read endpoints uncovered. A key that both reads and writes needs the read scope selected as well.

In your case, pair `read:plugins` with `write:plugins`. The first lets the script read plugins and their settings and download plugin files through the Plugins API. The second lets it upload plugins and versions, pick the version members are served, delete plugins and change installation settings.

A single scope breaks this pattern: `write:ip_allowlist` includes reading the IP allowlist.